**When to wrap a stubbed answer in `value`**

To make a Claude Code mod's `$.store.get` resolve to `7` in a test, have the stub return `{ value: 7 }`, because answers to mods API calls travel inside a wrapper object. Claude Code's events work differently: a stub for `tool.call` or `turn.step` hands back the event's own result, for example `{ result: 'ok' }` for a tool call. Stubs for `$.prompt.fill` and `$.session.send` belong with the events and return their event's result too. The wrapper used for mods API calls is the `value` field.